**Q: I've got a memory version ID on Amazon Bedrock. I can fetch just that one version with a GET, as long as I also have the store's ID, right?**

Yes. The beta Claude API for Amazon Bedrock has a Retrieve a Memory Version endpoint, and its path carries both identifiers:

```
GET /anthropic/v1/memory_stores/{memory_store_id}/memory_versions/{memory_version_id}
```

The memory store's ID goes in `{memory_store_id}`, and the ID of the version you want goes in `{memory_version_id}` at the end. The path is the same one used by List Memory Versions with the version ID added as a final segment, and the method is GET in both cases.